Priya manages a small infrastructure team. Her troubleshooting guides were drafted from old incidents, and she wonders how to tell whether they work on anything else, and how to switch things on without a big-bang launch.

The last two phases of the `oncall-setup` skill address both questions. The skill is a markdown instruction file in Anthropic's oncall-kit GitHub repository, a reference implementation that is not maintained, and it guides Claude through five gated setup phases numbered 0 to 4. Phase 3, Validate, has the goal to "prove the drafted playbooks against incidents they weren't built from." Phase 4, Install, has the goal to "turn it on, narrowest first." The skill runs no more than one phase per turn, so Priya would review the Validate results at its gate before Install begins.